Brand Voice is a Claude marketplace plugin whose listing includes the use case "Getting Brand Guidelines Out of People's Heads". The problem it describes is brand knowledge that lives with a few senior people and in scattered documents, not somewhere Claude can use it. According to the listing, Brand Voice pulls that knowledge together into guidelines Claude can act on, so institutional knowledge stops being a bottleneck.